**Q: First Claude Cowork project for a new team: what should it be?**

Nicole Judson, Influencer Marketing Manager at Miro, told Anthropic: "Start with the task you dread most, not the one that sounds most impressive." For her that task was content review, which she described as high-volume, tedious and low in creative reward, and she said that is exactly where Cowork delivered. Judson managed nearly 90 influencers across three events in Miro's global event series. The errors she caught were often small, such as capitalizing "Sidekicks," but they added up across so many creators on a compressed timeline.